`reqwest` is the HTTP client crate that the Rust MCP (Model Context Protocol) client tutorial, docs version 2026-07-28, uses to call the Anthropic Messages API directly. The reason for the direct call is fidelity: the content blocks of every reply are kept verbatim. This matters whenever a reply includes a signed thinking block, meaning a thinking block that carries a `signature`.

```toml
reqwest = { version = "0.13", features = ["json"] }
```